The Zoom Healthcare API uses `https://api.zoom.us/v2` as its base URL, according to the healthcare reference (`healthcare.md`) in the Zoom plugin, a partner-built Claude plugin in Anthropic's knowledge-work-plugins repository. The same file names the canonical OpenAPI JSON for this API, which Zoom hosts on its API Hub:

```
https://developers.zoom.us/api-hub/healthcare/methods/endpoints.json
```

For authentication details, the reference links to a separate file, `authentication.md`.